**How to locate a silent prompt-cache invalidator in Claude API requests**

Prompt caching on the Claude API is a prefix match, so one changed byte early in a request makes everything after it miss. When repeated requests stop reading from cache and no error appears, compare the requests themselves.

1. Log the full JSON body of several consecutive requests.
2. Remove every `cache_control` marker from the logged bodies. In a multi-turn conversation the marker moves to the newest turn, so it always differs between neighbours. That difference breaks nothing, because blocks marked earlier still count as cache hits.
3. Diff each request against the one that follows it. Expect a difference at the end, where the new turn was appended.
4. Inspect the overlap. The earlier request's prompt should reappear byte for byte as the start of the later one. The first place inside that region where the two differ is the invalidation point.

This procedure finds bugs that reading the code tends to miss: a serializer whose output is nondeterministic, a library that reorders keys or fields, or a value that stays fixed within one request but changes between requests.

Logging can be avoided on platforms that offer cache diagnostics, a feature that runs the same comparison on the server. It is opt-in. Send a `diagnostics` object on every request, setting `previous_message_id` to `null` the first time and to the `id` of the preceding response afterwards:

```json
"diagnostics": {"previous_message_id": null}
```

From the second turn on, `diagnostics.cache_miss_reason.type` reports which part diverged: the model, the system prompt, the tools, or the message history.